**Q: I'm just starting on a Zoom chat integration and have been reading the Zoom plugin for Claude. What does it actually expect me to do with channels? Is it only about posting messages, or is there a channel-management side too?**

There is a channel-management side. The Zoom plugin, found in the partner-built section of Anthropic's knowledge-work-plugins GitHub repository, has a team-chat skill that names two typical channel-management use cases for the Zoom Team Chat API. The first is listing the channels a user can see, so that the user can pick a destination from them. The second is creating channels, and this one comes with a condition: it applies only where the API and the account's policy support it.